**Q: Who reads what in the Claude Code eval hill-climbing setup? Short version, please.**

There are two roles. The analyzer is a single fresh subagent, spawned for a round through the Claude Code Task tool, and it reads train-split transcripts of your Claude app and proposes a change. The outer session reads no transcripts, and for choosing changes it sees scores only. A new subagent each round keeps transcript content from piling up in the outer session's context. The separation is also the data-isolation guarantee: held-out test data can't leak into a proposed change, because the thing proposing changes never sees anything but train.